A QA engineer notices that today's build passed while running far fewer tests than the last good one. A colleague also dismisses a long merge wait because the build in progress shows no failures. She suspects both readings are too comfortable.

The worked paging example in `ONCALL.md`, from Anthropic's On-Call Kit, covers both cases. It is written for a fictional webshop CI team, and real teams are told to replace every value. One row pages when the executed-test count "drops >10% vs last good build", sustained for 1 build and never exempt, because "a green pipeline running fewer tests is a coverage incident, not a quiet day".

Another row exempts long merge-queue waits during a merge wave: >30 commits/hr and the latest trunk build finished green. Absence of failures counts only on a finished build, since "an unfinished green build proves nothing."